Connecting the Claude Office add-in straight to Google Vertex AI requires a Google OAuth client and a region with Claude model quota, which is typically `us-east5`. The project and region are recorded in the manifest as `gcp_project_id` and `gcp_region`, while the OAuth client's credentials become `google_client_id` and `google_client_secret`. Admins who run `/claude-for-msft-365-install:setup` from Anthropic's `claude-for-msft-365-install` plugin reach this configuration by choosing the path called `vertex`.